In a single sitting, Kenji rewrote the opening of his bug-triage prompt, reordered its inputs and wrapped the bug report in XML tags. The score from his automated tests of Claude on Vertex AI went up slightly. He can't tell which edit helped, or whether one of them hurt.

The prompt engineering method in Claude Academy's course Claude with Google Cloud's Vertex AI avoids this confusion. Make one change at a time, evaluate its impact, and then decide whether to keep it or try a different approach. Working this way reveals which techniques work best for the specific use case. Kenji returns to his earlier version and adds only the XML tags, then runs the evaluation. He keeps the tags if the score improves and drops them if it doesn't, before testing the new opening separately.